**What does this mean? It came back from a Claude Tag API Bundle update.**

```text
read_only_repositories: the bundle grants write access to what an entry names; send `repositories` too; `details.repositories` lists each one
```

That is the message for `repository_writable`, a status `400` error in the Claude Tag API, which is in beta for Claude Enterprise organizations. Your update included only `read_only_repositories`, and one of the entries that you added names a repository to which the Bundle currently grants write access. Write access is the `repositories` list, which you left out.

If the downgrade to read-only is deliberate, resend with both `repositories` and `read_only_repositories`. If the repository should stay writable, remove the entries shown in `error.details.repositories` and send the rest.